Trying the original model again on each new message of a conversation it already declined is likely to produce another decline, and some declines are billed. A developer on Claude Platform can skip that attempt by addressing subsequent turns to whichever model gave the answer, accepting that the original model is given up for those turns. This spend-control practice for refusals and fallback is called staying on the fallback model.